`setMcpPermissionModeOverride(serverName, mode)` is a `Query` method in the TypeScript Agent SDK that overrides the permission mode for one MCP server's tools with a stricter mode than the session's. Passing `null` clears the override. The override takes effect only while the session is in `bypassPermissions` or `auto`, the modes that skip per-action prompts; in other modes Claude Code ignores it. The method is available only in streaming input mode and requires TypeScript SDK v0.3.187 or later.

```typescript
setMcpPermissionModeOverride(
  serverName: string,
  mode: 'default' | 'auto' | null
): Promise<{ warning?: string }>;
```